**Users send questions or links. Which web tool for which?**

*Travel-planning chatbot on the Claude API. Some people ask "what festivals are in Lisbon this summer?", others paste a hotel's URL. One tool or two?*

Those are two different starting points, and Claude Platform has a web tool for each. The festival question comes with no address, so it suits the web search tool, which searches the web and cites what it finds. The pasted hotel link suits the web fetch tool, which reads content from specific URLs and brings it into Claude's context.

Both accept `allowed_domains` or `blocked_domains`, though not both lists in one request. They treat paths differently: web search supports entries like `example.com/blog`, while web fetch matches on the domain alone, so path entries never match it.